**Memo: raising plan quality in our research pipeline without a full model upgrade**

Our multistep research pipeline runs on a Claude Haiku model. Most of its turns are routine, such as fetching, extracting and reformatting, but the final report is only as good as the plan behind it. This memo compares two ways to get better plans.

*Option A: replace Haiku with a larger model.* Every token, including the routine ones, would then come from the larger model.

*Option B: keep Haiku and add the Claude API advisor tool.* This tool is in beta and needs the header `advisor-tool-2026-03-01`. It lets a fast, low-cost executor model (Haiku, in our case) consult a more intelligent advisor model partway through generation. The advisor reads the conversation and returns a plan or a course correction, and the executor carries on with the task.

An Opus or Fable advisor suits a Haiku executor. We should expect to pay more than we do for Haiku alone, but less than Option A would cost.

The pipeline matches the profile the tool is meant for: long-horizon agentic work, a category that also covers coding agents and computer use, where mechanical turns dominate and the plan is crucial. In that setting quality comes close to running the advisor model alone, while the bulk of generation is billed at executor rates. The gain narrows as the executor's capability nears the advisor's.

Our colleagues who run Sonnet on complex tasks face a different calculation. For them, an Opus advisor keeps total cost similar or lower, and Claude Fable 5.2 gives the largest quality lift.

*Recommendation:* trial Option B. Results depend on the task, so we will measure cost and quality on our own research jobs before committing.